**Decision guide: choosing a tool for an Anthropic Admin API task**

Anthropic's Admin API is used to manage an organization. Since Aug 26, 2026, part of it has been available in beta through the ant CLI, a command-line tool, and through Anthropic's SDKs. Which tool fits depends on the task.

**Step 1: Check whether the task is in the covered set.** The CLI and SDKs handle organization info, members, invites and workspaces. They also handle API keys, rate limits, service accounts, workload identity federation, and customer-managed encryption keys. For any of these, there is no need to write raw requests or to work by hand in the Claude Console.

**Step 2: For a covered task, choose between terminal and code.** The ant CLI serves work at the command line. For a program written in Python, TypeScript, C#, Go, Java, PHP, or Ruby, use that language's SDK and look under `client.beta.organization`, which is where the Admin API is found.

**Step 3: For a task that was left out, use curl.** Two groups were not included when the Admin API came to the CLI and SDKs:

- Usage and cost reports
- The Claude Enterprise user-management and analytics endpoints

Anthropic said on Aug 26, 2026 that these "remain curl-only for now."

As an illustration, a job that deals with workspaces and also pulls a cost report would have been split on that date. The workspace part could run through an SDK or the ant CLI, while the cost report called for curl.